The share of a 5-hour usage limit that a saved conversation would take by itself, without counting anything already used, is the estimate Claude Code displays in its "Resume this conversation?" dialog. Read it as the cost of that one conversation and not as a running total. Subscribers on Pro, Max, and Ultra plans may see this dialog when they reopen a saved session.